**Q: Once my callback has the Zoom authorization code, I believe the server trades it for tokens, stores them per user, and switches to Bearer auth for API calls. Have I got that right?**

You have. The OAuth flows guide in the Zoom plugin, a partner-built Claude plugin in anthropics/knowledge-work-plugins, shows the app server making this exchange in User Authorization OAuth:

```
POST /oauth/token
grant_type=authorization_code
code={CODE}
redirect_uri={URI}
Authorization: Basic {CLIENT_ID:CLIENT_SECRET}
```

Zoom answers with `access_token`, `refresh_token` and `expires_in`. The app stores the tokens encrypted, per user, and then calls the Zoom API with the header `Authorization: Bearer {ACCESS_TOKEN}`. Basic authentication with the client credentials is for the token exchange, and the Bearer header is for API requests.